A travel-booking startup is preparing the build machine that will deploy its Claude agents with Terraform. The machine's image carries an old Terraform release, and someone has added every Terraform-generated file to `.gitignore` to keep the repository tidy.

Both choices need changing for the Anthropic Terraform provider, `anthropics/anthropic`, which is in beta. The first change concerns the Terraform version: use 1.11 or later, because write-only secrets need it. The team should upgrade the build image, along with any laptop that runs the same configuration.

The second change concerns `.terraform.lock.hcl`, Terraform's dependency lock file. It should be committed, so the team removes it from `.gitignore` and checks it in beside the configuration files.